Zainab's company routes Claude Code through a slow internal gateway. Some requests give up before any reply arrives, and others fail with a 400 error that gives no reason.

Claude Code 2.1.347 changed both cases. On custom base URLs, gateways, Bedrock, Vertex and Foundry, the wait for a first response ends at 5 minutes instead of 5 to 6. To wait longer, raise the environment variable `CLAUDE_STREAM_IDLE_TIMEOUT_MS`.

For unexplained 400 errors behind gateways and on Bedrock, Vertex and Foundry, Claude Code retries once, then turns off optional API features until `/clear`. Zainab raises the timeout for her slow gateway. She also tells her team that after one of these recoveries, the optional features stay off until they run `/clear`.